**If a Skill built the comps table, can I forward it straight to my manager without checking the numbers?**

Check it first. Before output that Claude produced with a Skill leaves your desk, trace the numbers that matter back to their sources. That holds for all six Claude for Financial Services Skills, which are in research preview for Claude for Financial Services users admitted from the waitlist, and it carries over to work beyond them.

Treat the comps spreadsheet, a table benchmarking a company against its peers, like a first draft from a new analyst. Follow two or three of the valuation multiples back to the underlying fundamentals. If a figure doesn't tie out, tell Claude and ask for a revision before you share the file.